While mapping out where his company's AI agents keep context, a platform administrator at a game studio fills in the lifespans of the memory stores his team runs. One cell stays empty: how long data is kept on the server side when no one has changed anything.

Anthropic's Zero Trust for AI Agents guide gives a figure in Phase 7 of its agent implementation workflow, the phase on safeguarding agent memory. For enterprise deployments, it states, server-side retention defaults to 30 days. The number is a default, and the guide states it for enterprise deployments.

The statement appears in the guide's discussion of context retention policies, which limit how long sensitive context persists. For further detail the guide refers readers to the data usage documentation.